# How to finish replacing a setup-created MCP tunnel CA on Helm

These steps are for a Claude Enterprise MCP tunnel that was deployed with Helm and no certificate of your own, so the setup component created its certificate authority (CA). They start after you have recorded the old CA fingerprint, deleted the stored CA and run setup with a setup token. If your install isn't named `mcp-tunnel`, use its name instead.

**1. Serve the new certificate.** Confirm that the stored CA signed the stored server certificate. The first command replaces any `ca.crt` in your current directory. The restart and the status command run only when verification succeeds.

```bash
kubectl -n mcp-tunnel get secret mcp-tunnel -o jsonpath='{.data.ca\.crt}' | base64 -d > ca.crt
kubectl -n mcp-tunnel get secret mcp-tunnel -o jsonpath='{.data.tls\.crt}' | base64 -d |
  openssl verify -no-CApath -no-CAstore -CAfile ca.crt &&
  kubectl -n mcp-tunnel rollout restart deployment/mcp-tunnel &&
  kubectl -n mcp-tunnel rollout status deployment/mcp-tunnel
```

Without `OK`, stop and revoke nothing.

**2. Compare fingerprints.** Print the CA fingerprint again. If it matches the old one, revoke nothing, check the procedure's conditions, and start again at **Delete the stored CA**. If it differs, wait until no old pod remains, then test the tunnel with a tool call.

**3. Revoke the old CA.** Once the test passes, ask an Owner to revoke the CA with the old fingerprint under **Certificates** on the tunnel's page. Revocation takes effect at once: requests fail on any install still using that CA until an Owner adds it again or you replace it.

**4. Retire the setup token.** Hold on to it until the test passes. An Owner then revokes, under **Setup tokens**, each token that you got for this replacement, unless it is already revoked. Delete any `tunnel-setup` Secret.